A homework helper for a chemistry class uses `claude-opus-5` to browse reference sites. Its TypeScript browser code has a request hook that blocks navigations to unlisted sites, but Claude isn't told, so a blocked link looks like a dead click.

The SDK browser toolset class (beta, TypeScript and Python) lets the driver report these blocks. For each navigation the request hook stopped, the driver adds one entry to `state_changes` in its `browserState` report:

```typescript
{ type: "navigation_refused" }
```

The Python form is `anthropic.tools.browser.BetaNavigationRefused()`, returned from `_browser_state`.

However many entries a report holds, Claude reads one line covering all the refused navigations. That line contains no URL, so it doesn't say which address was blocked. It appears as text outside the `browser_state` block, since a refused navigation isn't an API state change.